Ingrid runs operations for an online furniture shop. The application code is someone else's job; hers is the files that define the cloud setup and the packaged images that the services run in. Before a release she wants to know whether a setting is wrong or an image carries a flaw.

Two of the scanning types in the Snyk Security plugin, listed in the Claude marketplace, cover her area. IaC scanning, where IaC means Infrastructure as Code, finds security misconfigurations in cloud infrastructure. Container Security scanning checks container images for vulnerabilities.

The difference tells her which to use. A badly configured cloud resource is a misconfiguration, so it falls under IaC. A weakness inside an image is a vulnerability in a container, so it falls under Container Security. The plugin's tool list includes `snyk_iac_scan` and `snyk_container_scan`.